Create once, then reuse: that is how a programmatic-access Helm deployment of an MCP tunnel (Claude Platform research preview) treats the tunnel it makes for itself. On the first install, the setup component creates the tunnel and saves both its ID and its domain in the `mcp-tunnel` Secret. Upgrades and token rotations rerun the component, which reads the saved ID rather than making another tunnel. The setting that asks for that initial creation is `tunnel.id`, and only when it is left empty.